**Choosing an Anthropic API for organizational reporting**

Reporting requests tend to sound alike, but Anthropic splits the data across four APIs. Start from the question you need answered.

*How are our developers using Claude Code?* An organization on the Claude Platform should call the Claude Code Analytics API. It follows Claude Code sessions, code changes, and tool usage, reported daily for each user. The credential is a Console Admin API key, which an organization admin creates on the Admin keys page of the Claude Console.

*How widely has our company adopted Claude?* A Claude Enterprise organization should call the Claude Enterprise Analytics API. Its endpoints return engagement, adoption, and cost data across Claude products such as chat, projects, and Claude Code. The credential here is an Analytics API key, created in claude.ai by the primary owner.

*How many tokens did we consume, and what did they cost?* This question is about consumption, not product analytics, so it belongs to the Usage and Cost Analytics API. Both Claude Console organizations and Claude Enterprise organizations can use it.

*Where is audit and compliance data?* That data comes from the Compliance API, which has key types of its own and its own access setup.

| Need | API |
| --- | --- |
| Claude Code sessions, code changes, tool usage (Claude Platform) | Claude Code Analytics API |
| Engagement, adoption, cost (Claude Enterprise) | Claude Enterprise Analytics API |
| Token usage and costs (either organization type) | Usage and Cost Analytics API |
| Audit and compliance data | Compliance API |

An organization that runs both the Claude Platform and Claude Enterprise can provision both product analytics keys and query each of those two APIs for its own data.